**Background sessions in Claude Code now ask whether I trust the folder. Can I skip that?**

You can. Claude Code 2.1.341 made background sessions and demo mode (`IS_DEMO`) ask for folder trust. To skip the question, set `projects["<path>"].hasTrustDialogAccepted` to `true` in `~/.claude.json`, and write Windows paths with `/`.

Two related changes shipped in that version. Claude asks before it uses a worktree of another repository, such as a submodule, that you haven't trusted. In VS Code, chats start only in folders that you trust, and this includes your home folder.